Teachers on a language-learning platform request a review of 600 vocabulary exercises. The backend closes its connection at the first "batch ended" event, and sometimes a second pass that the agent launched afterward never reaches the teachers.

The batch is a workflow run in Claude Managed Agents (beta): one execution of a program the agent wrote to coordinate many agents. A session isn't limited to one. When the agent reads a run's result, it can start another run, so `workflow_run.status_ended` closes that run and nothing more.

Keep reading the stream after a run ends. Record every new `workflow_run.created`, remove each run at its `workflow_run.status_ended`, and check again for open runs before concluding. The work is done once none remain and a later `session.status_idle` carries `end_turn` that your own request, such as an interrupt, didn't cause.